When Oluwaseun restarts a host, Claude Code sessions get cut off midway through a turn, sometimes with a background test run unfinished.

The Claude Code self-hosted runner (public beta on Team and Enterprise plans) has `--drain-wait-sec <n>` for this. Once the drain starts, the runner waits up to N seconds for each session's in-flight turn and background tasks to finish before terminating the child process. The drain starts on `SIGTERM`, unless `--defer-shutdown-max-min` is set to postpone it. The default is `0`. Oluwaseun sets `--drain-wait-sec 120`, or `SELF_HOSTED_RUNNER_DRAIN_WAIT_MS=120000`, and raises the host's stop timeout too.

During that wait, a background task that has just finished still counts as running until the follow-up turn that reads its result starts. That allowance lasts at most the window set by `SELF_HOSTED_RUNNER_BG_RESULT_GRACE_MS`.